**Programs in the Verification Portal**

**Programs** at portal.anthropic.com is where an approved Claude Platform company opens **Enterprise Frontier Safeguards** (EFS, beta) to begin setup. The page shows a setup button, such as **Finish setup**, which starts a series of prompts. They ask how each organization is used and whether it processes PHI. Usage must be answered according to real use, following the definitions of internal use and customer use. Selecting **Customer use** is a choice that the company can't undo itself.